**Q: I want to print the instructions that Claude Tag has for a whole Slack workspace, using Python. Do I pass Slack's workspace ID?**

Pass the Claude Tag API's ID instead. Get Slack Workspace takes an ID that begins with `slws_`, which you find by filtering List Slack Workspaces with `slack_workspace_id`, Slack's own ID. In the Python SDK the call looks like this:

```python
client = anthropic.Anthropic()

workspace = client.beta.organization.claude_tag.slack_workspaces.retrieve(
    "slws_011CZkZnWa7xPc3uJfZe5LgT"
)

print(workspace.settings.instructions)
```

The returned workspace object exposes its settings under `settings`, so `workspace.settings.instructions` is the field you want. The Claude Tag API is in beta and available to Claude Enterprise organizations only.